# Troubleshooting expectations about AI Fluency for students

Students can arrive at the Claude Academy course AI Fluency for students with assumptions that do not match what it teaches. Each entry states an assumption and corrects it.

**"I expected a list of prompt tricks."**
The course does not center on prompt tricks or shortcuts. It builds lasting skills with the 4D Framework, which consists of Delegation, Description, Discernment and Diligence. The aim is AI collaboration that is effective, efficient, ethical and safe, in learning contexts and in career contexts alike.

**"I worry that studying with AI will cost me my integrity."**
That concern is the central question of the course. It asks how a student can use AI to genuinely improve learning and career success while leaving their own growth and integrity uncompromised.

**"An AI study setup will end up doing the learning for me."**
Learners are taught to configure an AI learning partner along with a living learning journal, and both are set up so that they add to learning instead of substituting for it.

**"A resume improved with AI will not sound like me."**
CV and resume improvement is one of three career uses that the course covers, alongside career exploration and interview practice. In all three, students learn to use AI while maintaining their authentic voice.

**"This only applies to coursework."**
The practical applications extend to career planning as well as academic work, and they include developing professional skills.